Soo-jin, an architect, has one project folder with its own habits: meeting notes are named by date, and nothing in the archive subfolder should be edited. She explains this each time she points Claude Cowork at the folder in Claude Desktop, and those rules make no sense for her other work.

For a folder selected in a Cowork session, she can add a file named `CLAUDE.md` to it and describe how Claude should work there:

```markdown
Name meeting notes by date.
Do not edit files in the archive subfolder.
```

Soo-jin can create and edit the file herself, or ask Claude to do it. When Claude reads or changes the file, the session lists it as **Folder instructions**. Preferences meant for all Cowork sessions go in Global instructions under **Settings > Cowork**.